A school operations officer asks which bus contractor has been chosen for next year. One result is an old chat remark, another is a recent email, and they name different firms. A flat, confident reply would hide both the weak evidence and the disagreement. The knowledge-synthesis skill in the enterprise-search plugin, from Anthropic's knowledge-work-plugins repository, lists two anti-patterns (things Claude is told not to do) that apply here: "Present uncertain information with the same confidence as well-supported facts" and "Present conflicting info without flagging the conflict."

Three positive instructions replace them: "Flag confidence levels when appropriate," "Surface conflicts explicitly," and "Attribute all claims to sources." The skill's reasoning is that not all results are equally trustworthy. For the officer's question, the reply would state that the two sources disagree, mark the old chat remark as less certain, and name the source behind each claim.